While building a trace viewer for an insurance-quote chatbot, a developer needs to know where in Claude's live output to find the `input_transformations` array, and why one trace shows it twice with different entries.

The array appears in a streamed Claude Messages API response when the request sends the beta header `thinking-binding-controls-2026-08-01`. Under that header, the `Message` object in `message_start`, the first event of the stream, carries `input_transformations` alongside its empty `content`.

The second copy comes from a server-side fallback that happens mid-stream. After such a fallback, the final `message_delta` event carries the array again, this time with the entries of the serving model.

The viewer should read the array from `message_start`, then inspect the final `message_delta`. If the array is present there, the viewer labels those entries as belonging to the serving model.